Test-deploying Anthropic's example Claude support agent takes a chat window and a command to open it. The bot logic in the `ChatBot` class can be ported to any language, while the example's window is Python only because it is built on a Python framework. That framework is Streamlit. Its setup lives in a `main()` function in `app.py`, which this block invokes:

```python
if __name__ == "__main__":
    main()
```

The command that runs it is `streamlit run app.py`.